**Can I postpone the major upgrade and keep client-side compaction by staying on TypeScript SDK v0.129.0 or Ruby SDK v1.74.0?**

Those versions won't give it to you. The tool runner's client-side compaction option, which summarized a conversation with an extra request from the client, broke before it was deleted. It stopped working in TypeScript SDK v0.129.0, where passing `compactionControl` threw an `AnthropicError`. It stopped working in Ruby SDK v1.74.0, where passing `compaction_control:` raised an `ArgumentError`.

The SDK versions for Claude API version `2026-10-21` then remove both options completely. The replacement is server-side compaction, in which the API does the summarizing: pass the `compact-2026-01-12` beta and put a `compact_20260112` edit in `context_management`.